After fifteen years of programming, Dmitri has inherited a logistics company's billing system. He has no need to hear what a loop is. What he lacks is knowledge of this particular code, and he suspects that a teaching add-on for Claude Code would waste his time on basics.

The Explanatory Output Style plugin, one of Anthropic's own plugins, aims elsewhere. It instructs Claude to offer brief explanations, called insights, before and after writing code, and its README lists what they focus on:

- specific implementation choices for the user's codebase
- patterns and conventions in the code
- trade-offs and design decisions
- codebase-specific details rather than general programming concepts

The last point answers Dmitri's concern, because the stated focus is the project in front of him. The README also cautions that the plugin's additional instructions and output cost tokens, which he must accept before installing.